**Q: Why does the report-builder skill in Anthropic's Small Business plugin ship with a whole file of "gotchas"?**

A: The file, `small-business/skills/report-builder/reference/gotchas.md` in the GitHub repository anthropics/knowledge-work-plugins, lists failure modes that produce a report that "looks right and is quietly wrong." It calls these the dangerous ones because of where the reports go next: small business owners forward them to banks, boards and accountants. Each entry names a mistake, explains why it matters, and sets a bad version beside a good one. A typical case is a revenue figure added up across QuickBooks, Shopify and Stripe, which reads as a normal number but counts the same sales more than once.